Card in hand, an indie game developer is about to add funds so that his dialogue tool can generate shopkeeper lines through the Claude API. Then he remembers that he already pays for Claude Max every month and wonders whether a separate purchase is the only way to begin.

It isn't. Claude Max, Ultra, and Team plans include monthly API credits, and claiming them is a way to start using the Claude API without buying credits first. As a Max subscriber, he claims the credits that come with his plan. They are a benefit of the subscription, since the Claude API itself has no free tier and a new account includes no free credits. The other route is purchasing credits on the Claude Console's Billing page, `platform.claude.com/spending/billing`, where the minimum is $5 USD.